The Messages API and the Text Completions API handled mid-response prompting, meaning having Claude continue from a partial response that the caller supplies, in different ways. In the Messages API, Claude continued the response when the last message had the assistant role. In the Text Completions API, the response could be pre-filled directly in the prompt string. This description comes from a reference answer in the evaluation set of the July 2024 Claude Cookbook guide "Retrieval augmented generation" and was written for older, Claude 3-era models.